When Claude wants to store or retrieve a note during a long agent task on the Claude API, it only asks; your application does the work and reports the outcome to Claude. The request arrives as one of six possible commands, namely `view`, `create`, `insert`, `str_replace`, `rename` and `delete`, and your code must handle all of them. This division of labor, with Claude issuing commands and developer code executing them, is how the memory tool operates. No note is written or read unless your code writes or reads it.